`thinking: {type: "disabled"}` turns thinking off on Claude Opus 5, which accepts the setting when effort is `high` or lower. Claude Fable 5.2 (`claude-fable-5-2`) does not accept it. Adaptive thinking, in which the model determines when and how much to think, is always on for Claude Fable 5.2, and the disabled setting returns a 400 error whatever the effort level. When migrating Messages API code, remove the field and use lower effort levels to control token spend.